"Acceptance Not Required for Having Copies" is section 9 of the GNU General Public License v3.0, included for FFmpeg 7.0.2 in the anthropics/skills repository's THIRD_PARTY_NOTICES.md. It says that a person may receive or run a copy of the Program, meaning the licensed software, without accepting the License. Ancillary propagation that happens solely because peer-to-peer transmission was used to receive a copy needs no acceptance either. Modifying or propagating a covered work (a work under the License) does indicate acceptance, since nothing other than the License permits those actions and they infringe copyright if it is not accepted.